Millions of Americans need to prepare and file their taxes accurately every year, and Intuit's flagship product exists to help them do that. Anthropic's case study of Intuit, a financial technology platform for consumers and small businesses, describes adding Claude-generated tax explanations to this product. Its name is TurboTax.